Ravi, a sales coordinator, asks Claude in a busy Slack thread to update a record in a connected tool. In the past, when a step like that needed his sign-off, Claude declined, and he opened the tool and made the change himself.

Claude Tag changed this in the Claude Code 2.1.300 release of October 14, 2026. For connector actions that need your approval, it added a private card in the Slack thread with two choices: Allow once and Deny. Claude asks instead of refusing, so Ravi can choose Allow once to let the action go ahead, or Deny to stop it, without leaving the conversation.

The card is private to the person whose approval is needed. Others in the thread only see that Claude is waiting on Ravi.